**Getting several tasks moving at once in Claude Code**

A developer with more than one task in flight has two things to settle in Claude Code: how much steering to do personally, and whether execution belongs on the local machine or in the cloud. Involvement can mean directing each conversation by hand or leaving a group of workers for Claude to coordinate. Those differences distinguish five options: projects (public beta on Pro, Max, Ultra, Team, and Enterprise), dynamic workflows, agent teams (experimental, off by default), agent view (research preview), and subagents.